# Worked Example: Starting a Plan and Finding Its Decisions in html-plan

Suppose a developer wants a send-later feature and uses html-plan, a community plugin that writes an implementation plan as one HTML page. The request is the `/html-plan` slash command with the task described after it, as in the example from the plugin's README:

```
/html-plan add send later to the composer
```

The developer begins at the Title, the top of the plan. The Title answers the question "What is this?" and takes the form of a short name. Under the label "Why", the developer finds their own words.

Next come the decisions. Every decision in an html-plan page carries a number. At the bottom of the page is a button with a label such as "3 to answer". Pressing it moves the developer to the next decision that they have not opened yet, so the button offers a route from one unopened decision to another.

A finished page is available for anyone who wants to study the format before running the command. The plugin ships a full example plan at this path:

```
skills/html-plan/examples/scheduled-send.html
```